Someone deciding which parts of the Zoom Video SDK for Android API to concentrate on can begin with five areas. Session lifecycle and join context is listed first, followed by audio/video helpers and then participant/user helpers. The fourth area is share/chat/command channels, and the last is raw data interfaces and delegates. This list of five comes from the Android reference map, which belongs to the video-sdk skill of the Zoom plugin for Claude, a partner-built plugin in the `anthropics/knowledge-work-plugins` repository on GitHub.